As a scope on an Enterprise Admin API key, `read:org_audit` permits reading only and is designed for security audits. Its list is closed: user management read endpoints, Compliance API read endpoints, Plugins API `GET` endpoints, Connectors API `GET` endpoints (beta), and the IP allowlist read endpoint (beta). Other APIs fall outside it. The Spend Limits API and the analytics APIs are two examples that the scope doesn't cover.